Before shipping, the developer of a car-buying advisor wants a unit test for the code that merges a late-arriving summary into a chat that kept moving. She needs a fixture with a known right answer.

Background compaction on the Claude API, in beta behind the `compact-2026-09-04` header on select models, gives a clear one. The app sends a compaction request, which asks Claude to summarize the history, carrying messages 1 to 5. While it runs, the shopper keeps chatting and messages 6, 7 and 8 are appended, so the full history holds eight messages. The response then arrives with `stop_reason` `"compaction"`.

After the swap, the expected history is the compaction block first, followed by messages 6, 7 and 8 in order. Messages 1 to 5 are gone, replaced by the block. A result missing 6 to 8 means the swap removed too much.